**Handover note for the incoming owner of our EFS workspace**

You're inheriting a Claude Platform workspace that uses Enterprise Frontier Safeguards (EFS), the beta program under which Anthropic doesn't retain our prompts and responses and writes encrypted Sealed Safety Data to a bucket we own. Four routine-looking tasks need care.

*Tidying the bucket.* Leave it alone. Our bucket receives Safety Cases, which our own reviewers examine, so those reviewers may write their response files there. That is the single allowed change, and a bucket that received no Safety Cases wouldn't have even that one.

*Handling the encryption key.* We attached a customer-managed key. Attachment is permanent and switched off some features, so plan around it. If someone revokes or disables the key now that it has taken effect, requests on Claude Platform may go on succeeding for as long as an hour before the workspace's requests fail. A passing test call right after such a change proves nothing.

*Disconnecting the storage.* You may be asked whether we can drop the bucket and keep EFS. We can't: customer-owned storage is a requirement, and a workspace that gives it up is no longer on EFS.

*Retiring a bucket.* Once we've stopped using one, delete its storage destination if that's possible. If it isn't, speak with our Anthropic account team before taking away Anthropic's access to the bucket. That conversation is needed even after everything inside has passed the retention period.